How much a team uses Claude Code, and which tools it leans on, can be shown through a handful of measures: the number of sessions, their average length, the distribution of usage among Edit, MultiEdit, Write, Read and Bash, and the tool acceptance rate. Acceptance is reported once overall and then per tool for three of the five, namely Edit, MultiEdit and Write. These measures, filled in with sample data, make up the Usage Metrics part of the sample Claude Code Productivity Report in Anthropic's `claude-code-monitoring-guide` GitHub repository.